A developer adding OAuth to an MCP server for use with Claude has only one callback address to account for, because Claude's MCP client does not vary it from one surface to another. Anthropic's mcp-server-dev plugin records this among the Claude-specific authentication details in the auth reference of its `build-mcp-server` skill. The callback URL shared by all surfaces is `https://claude.ai/api/mcp/auth_callback`.